A Claude Code subagent that was previously listed as failed or completed can appear as running once more, both in the task list and in the Agent SDK's task events, with its agent ID unchanged. This is what a resume looks like. Claude Code begins another run of the existing agent and keeps the ID that the agent already had.